# `computer.py`, `browser.py` and `batch.py` in computer-use-best-practices

`computer.py`, `browser.py` and `batch.py` are three tool files in `computer_use/tools/` of the computer-use-best-practices project in anthropics/claude-quickstarts. The first does screen control with pyautogui, including zoom and key aliasing. The second drives headless Chromium through Playwright. The third implements `computer_batch` and `browser_batch`, which let the model chain predictable actions in one turn.

```
computer_use/
  tools/
    computer.py         pyautogui screen control (incl. zoom, key aliasing)
    browser.py          playwright headless chromium
    batch.py            computer_batch / browser_batch
```